A data analyst at a bike-share company wants to start an agent session from a nightly shell script. She remembers the command's name but not how to specify the agent or the environment, and she has been searching her shell history for an old example to copy.

In `ant`, the command-line tool for the Claude API, appending `--help` to any subcommand shows that subcommand's flags and parameters:

```bash
ant beta:sessions create --help
```

Sessions are in beta, which is why the resource starts with `beta:`. This command takes flags such as `--agent`, `--environment-id` and `--title`. The same suffix works on every other subcommand:

```bash
ant messages create --help
ant files upload --help
```

Position determines what she gets. Running `ant --help` alone lists the available resources, while `--help` after a subcommand describes the flags of that one command.